**I assumed I'd need my own background job to keep MCP access tokens fresh for Claude Managed Agents. True?**

Not for OAuth credentials that live in a vault, which is the Managed Agents resource where Anthropic manages credentials for you. A vault accepts MCP credentials in two forms. An OAuth credential comes with auto-refresh, so the refreshing is handled for you. A static bearer token is the other form, a fixed value suited to an MCP server that authenticates with a single token. Pick whichever form your MCP server uses, store it as a credential in the vault, and attach the vault to the session with `vault_ids`. The vault endpoints are in beta under the `managed-agents-2026-04-01` header.